Warehouse managers use an inventory-reconciliation agent built on Claude Opus 4.8, and they read its running commentary on a handheld scanner with a tiny screen. The notes the agent posts while it works are several lines long and mention things a floor manager has no use for.

Claude Opus 4.8 writes user-facing progress updates during long agentic tasks, and the prompt is where their shape gets adjusted. When the length or the contents do not suit the use case, the developer should describe explicitly what an update ought to look like and supply examples. For the scanner, the prompt could say:

```text
Keep each progress update to one short sentence that names the aisle
being checked and the number of mismatches found so far.
Example: "Aisle 12 checked, 3 mismatches so far."
```

The description covers both length and content, and the example shows the format.